Connecting a connector in claude.ai is a test of OAuth sign-in for an MCP server behind a Claude Enterprise MCP tunnel. You sign in at the authorization server, approve access, and see whether the connector shows as connected. The tools that the MCP server offers have their own check. To confirm those too, test the tunnel with a tool call.